An engineer on a language-learning app is drawing a diagram of where each part of a request ends up. The app asks Claude for flashcards in a fixed JSON shape, and she wonders which parts are kept after the call.

The feature involved is structured outputs, which has Claude reply in JSON following a schema. Its eligibility for zero data retention (ZDR) is qualified, and restrictions apply to Covered Models. Under these terms, prompts and Claude's outputs are not stored. The one thing cached is the JSON schema, for up to 24 hours since it was last used. In her diagram, the flashcard schema is the cached item, and the learner's prompt and the generated cards are not.

The same terms cover strict tool use, enabled with `strict: true` on tools, because it uses the same grammar pipeline as structured outputs.